**`Ctrl+R` in Claude Code's fullscreen rendering**

`Ctrl+R` opens a history search dialog when Claude Code uses fullscreen rendering, in place of the classic renderer's inline search. Typing filters the list, `Up` and `Down` move through the matches, and a preview pane shows the start of the highlighted match. `Ctrl+S` cycles the scope through this session, this project, and all projects. `Enter` or `Tab` places a match in the prompt input, and `Esc` cancels.